The `TranscriptsExpiryDays` parameter of the Enterprise Frontier Safeguards (EFS) CloudFormation storage template times two kinds of file. Transcripts expire after that many days, and review summaries do as well unless `ReviewExpiryDays` is shorter, in which case the shorter number applies. Its default is 28, the top of its 1 to 28 range, and it should stay there unless Anthropic gives you another number. An expired file turns into a noncurrent version that expires 3 days later. Removal can lag, since S3 rounds each step up to the next midnight UTC and clears expired files in the background.